SEP-2596, titled "Specification Feature Lifecycle and Deprecation Policy", is a Model Context Protocol (MCP) SEP of type Process. Den Delimarsky (@localden) created it on 2026-04-17 and is listed as both its author and its sponsor. The SEP has reached Final status and is preserved as a historical record of the design as it was accepted. Protocol changes made after finalization do not appear in it, so the current MCP specification and its changelog remain the authority for requirements.